**Q: I heard the Claude API prompt cache always dies five minutes after you create it, even if you keep hitting it. True?**

That is only half right. Five minutes is the default lifetime of the prompt cache, but the clock does not run only from the moment of creation. Every time the cached content is used, the 5-minute window refreshes, and the refresh carries no extra cost. An application that reuses the same content every few minutes therefore keeps extending the life of its cache.

When the gaps between your requests are longer than that, the Claude API lets you opt into a 1-hour cache duration. The longer window is not the default, and it comes at an additional cost.